**Batch-checking ZDR approvals in Python**

*Terse asker:* Forty end customers applied to Anthropic for zero data retention (ZDR). One call for all approvals?

*Answer:* No. The Claude API's list call for user profiles leaves the approval status out, so each profile needs its own retrieve by ID. With the Anthropic Python SDK, loop over the IDs you stored when you created the profiles:

```python
client = anthropic.Anthropic()

for profile_id in profile_ids:
    profile = client.user_profiles.retrieve(profile_id)
    print(profile.programs)
```

Here `profile_ids` is your own collection of forty IDs, which means forty retrieve calls. In each result, look for the data retention exemption status under `programs`; an approved customer shows `active`. Leave off any beta whose name starts with `user-profiles-`, because some of those omit the status.